**My tumor sample was sequenced on two lanes. For the nf-core/sarek samplesheet, I give each lane its own row, right?**

That's right. In the sarek 3.7.1 reference in Anthropic's Bio-Research plugin, a samplesheet that starts from FASTQ files is a CSV with the columns `patient,sample,lane,fastq_1,fastq_2`, and each lane of a sample has a separate row:

```csv
patient,sample,lane,fastq_1,fastq_2
patient1,tumor,L001,/path/to/tumor_L001_R1.fq.gz,/path/to/tumor_L001_R2.fq.gz
patient1,tumor,L002,/path/to/tumor_L002_R1.fq.gz,/path/to/tumor_L002_R2.fq.gz
patient1,normal,L001,/path/to/normal_R1.fq.gz,/path/to/normal_R2.fq.gz
```

Starting from BAM/CRAM files calls for a different header, `patient,sample,bam,bai`, which has no lane column:

```csv
patient,sample,bam,bai
patient1,tumor,/path/to/tumor.bam,/path/to/tumor.bam.bai
patient1,normal,/path/to/normal.bam,/path/to/normal.bam.bai
```